`disableDeploymentModeChooser` is a boolean MDM key in Claude Desktop's managed configuration, and its effect is to disable Claude.ai sign-in. Claude Desktop v1.3834.0 added it on 2026-04-21, as the only new configuration key of that release. An MDM (mobile device management) key name such as this one is what administrators use for plist or registry deployment.